`runner_reported_failure` appears in `CLAUDE_RUNNER_SPAWN_REASON` when the previous runner in a Claude Code self-hosted environment reported that the session failed on it, for example during checkout. The place to look is that previous runner's log. If many sessions get the value, check the image and the repository setup. The orchestrator passes the variable to the `spawn-runner` hook, which starts on-demand runners, from Claude Code v2.1.318 onward. Self-hosted environments are in public beta on Team and Enterprise plans.